Dmitri manages engineering policy at a hardware manufacturer that limits where developers may get Claude Code plugins. Teams keep creating new plugin repositories on the company's GitHub Enterprise Server (GHES) instance, and he is tired of approving each one by name.

When managed settings restrict which plugin marketplaces developers can add, the `hostPattern` source type in `strictKnownMarketplaces` allows all marketplaces from one host without enumerating the repositories. Dmitri puts this JSON in `managed-settings.json` or an equivalent MDM policy, with the pattern adjusted to his hostname:

```json
{
  "strictKnownMarketplaces": [
    {
      "source": "hostPattern",
      "hostPattern": "^github\\.example\\.com$"
    }
  ]
}
```

Any marketplace on that GHES host is then permitted, including ones that teams create later. Claude Code's GHES support is available for Team and Enterprise plans.